**Q: Total beginner here. How do I describe a function to Claude so it knows it can call it?**

You write a tool definition. In Python it is a dictionary with a `name`, a `description` of what the tool does, and an `input_schema` describing the arguments. The schema has `"type": "object"`, a `properties` entry for the arguments, and a `required` list. The Claude Cookbook "Tool choice" notebook defines a mock search tool, one that does not really search the web:

```python
web_search_tool = {
    "name": "web_search",
    "description": "A tool to retrieve up to date information on a given topic by searching the web",
    "input_schema": {
        "type": "object",
        "properties": {
            "topic": {"type": "string", "description": "The topic to search the web for"},
        },
        "required": ["topic"],
    },
}
```

Pass it to `client.messages.create` in the Anthropic Python SDK as `tools=[web_search_tool]`.